The candidate-status skill in the Greenhouse plugin for Claude locates a candidate across Greenhouse applications. It reports the req (the job requisition), the status, the stage expressed as k of n, and the number of days since activity. Scorecards are split into those that are in and those started but not submitted. The skill also says what is next, whom to ask, and what the next interview is.